**How did the day at Code with Claude London: Extended start and finish, and could people just drop in for office hours?**

After check-in and breakfast, the schedule for 20 May 2026 opened with a community general session on the Founder stage by Boris Cherny, Anthropic's Head of Claude Code, from 09:30 to 09:45 British Summer Time. It ended with a closing reception from 15:45 to 18:00. Demos and office hours both ran all day, but they worked differently. Attendees could drop by for a demo between sessions, while office hours required signing up in advance.